The business-types table in the tax-season-organizer skill of Anthropic's Small Business plugin covers two kinds of corporation. An S-corporation's income reaches the 1040 as W-2 wages plus K-1 distributions. A C-corporation files a separate corporate return, and self-employment (SE) tax does not apply to it, because payroll taxes apply instead. The skill's default is a sole proprietor unless the user specifies otherwise, and Claude is told to always state that assumption.